An office developer wants a hallway display to change when a Zoom meeting begins. His first draft asks Zoom for the meeting list every sixty seconds, all day.

The `build-zoom-rest-api-app` skill from the Zoom plugin in anthropics/knowledge-work-plugins advises against this kind of polling because it wastes API quota. It recommends webhooks, through which Zoom sends event notifications to the app in real time:

```javascript
// DON'T: Poll every minute (wastes API quota)
setInterval(() => getMeetings(), 60000);

// DO: Receive webhook events in real-time
app.post('/webhook', (req, res) => {
  if (req.body.event === 'meeting.started') {
    handleMeetingStarted(req.body.payload);
  }
  res.status(200).send();
});
```

The handler checks whether `req.body.event` equals `meeting.started`, processes `req.body.payload` if so, and responds with status 200 in every case. Setup details are in the `zoom-webhooks` skill.